Two weeks into a job at a video streaming startup, Andre has been told to change a Go function that other parts of the service call. He wants to know where it is used before he touches it, and he would like to ask in ordinary words.

His team has the Go LSP (gopls) plugin installed in Claude Code. The plugin integrates gopls, the official Go language server. According to its marketplace listing, Claude uses gopls to understand a Go codebase, navigate between definitions and references, identify issues and suggest refactorings. Users ask Claude for Go tasks in plain language, and one of the listing's two examples matches Andre's problem: "find all references to this function". The other example, "refactor this struct", shows how he could phrase a request to restructure a piece of code.